A game developer named Tunde prints his repository's full web address in the bar at the bottom of Claude Code. The address is long and crowds out everything else. He wants to see only a short name that still opens the page.

The Claude Code status line, the bar that displays whatever his configured script prints, supports clickable links made with OSC 8 escape codes. The link text sits between two sequences. The opening one, `\e]8;;URL\a`, carries the address. The visible text comes next, and `\e]8;;\a` closes the link. In Bash, with the address in `REMOTE` and the label in `REPO_NAME`:

```bash
# OSC 8 format: \e]8;;URL\a then TEXT then \e]8;;\a
printf '%b' "\e]8;;${REMOTE}\a${REPO_NAME}\e]8;;\a\n"
```

Tunde then sees the repository name, and he opens the address by holding Cmd (macOS) or Ctrl (Windows/Linux) and clicking.